Selecting single spreadsheet cells is a task where Claude's desktop control benefits from finer mouse handling. Complex spreadsheet operations might need several tries even with the right technique, so an application should allow for that. For cell selection with the computer use tool, rely on modifier-key combinations and on the fine-grained mouse actions named `left_mouse_down` and `left_mouse_up`.